Mireille, a platform engineer at a logistics company, maintains a pile of hand-written `fetch` calls that add, read, change and remove domain entries in her organization's Claude configuration. She would like typed methods in place of pasted URLs.

Those entries are the domains of a Claude Tag bundle, and the Anthropic TypeScript SDK manages them through the beta namespace `client.beta.organization.claudeTag.bundles.domains`. A bundle is an organization-level Claude Tag resource, and domains are one of the resources nested under it. The namespace has five methods: `create`, `retrieve`, `update`, `list` and `delete`.

```ts
const domains = client.beta.organization.claudeTag.bundles.domains;

await domains.create(bundleID, { ...params });
await domains.retrieve(domainID, { ...params });
await domains.update(domainID, { ...params });
await domains.list(bundleID, { ...params });
await domains.delete(domainID, { ...params });
```

Here `client` is the SDK client and `params` stands for each call's request parameters. All five methods sit under `client.beta`, so Mireille's replacement code relies on a beta interface.